A user's query becomes the numbers "0.1, 0.89", and a lookup answers with "0.295, 0.955", the stored vector that lies closest to it. That example comes from "Building with the Claude API", a Claude Academy course. The numbers that stand for the query are its embedding, the component that finds the nearest match is the vector database, and the exchange is the search part of the RAG (retrieval-augmented generation) flow.